Yuki runs a language school and has never bought a television ad. She found a streaming TV tool while browsing the Claude marketplace and would like to try it, but she has no account with the company behind it and wonders what comes first and what signing up costs.

The tool is Vibe.co, a self-serve streaming TV advertising platform. For people new to Vibe, the order has two steps. First, Yuki creates a free account at vibe.co. Second, she connects it to Claude from the marketplace listing at claude.com/marketplace/plugins/vibe-co, which carries an "Add to Claude" link.

The account matters because, according to Vibe.co's listing, Claude only sees the advertisers that the user's Vibe login can access. Once connected, Yuki can plan, launch and optimize TV campaigns by talking to Claude.